**How do I take a workspace off a service account in the Claude API?**

Send a `DELETE` request whose path names both the service account and the workspace:

```
DELETE /v1/organizations/service_accounts/{service_account_id}/workspaces/{workspace_id}
```

Here `{service_account_id}` identifies the service account and `{workspace_id}` identifies the workspace to remove from it. The Claude API calls this operation Remove Workspace From Service Account, and it is the only Service Accounts endpoint that uses the `DELETE` method.

The request must be authenticated with an OAuth access token that has the `org:admin` scope. You can obtain one with `ant auth login --scope org:admin` or through a workload identity federation rule; an Admin API key is not accepted.